**Q: `claude plugin details` isn't showing the display info I wrote in my plugin's `plugin.json`. I thought that file always won?**

For display metadata, it no longer takes priority. Claude Code 2.1.265 (September 8, 2026) changed the order so that the plugin's marketplace entry is preferred over `plugin.json`. The change covered two places: the Installed tab and the output of `claude plugin details`.

Your `plugin.json` still matters, because Claude Code fills gaps from it. Where the marketplace entry supplies a piece of display metadata, that value is shown, and where it leaves something out, the `plugin.json` value appears. If the displayed text looks wrong to you, compare the two and correct the marketplace entry first.